**`disableAllHooks` and managed hooks in Claude Code**

The `disableAllHooks` setting respects Claude Code's managed settings hierarchy. Managed hooks are hooks that an administrator has configured through managed policy settings. Setting `disableAllHooks` in user, project, or local settings has no power over them, so they continue to run. Disabling managed hooks requires `disableAllHooks` to be set at the managed settings level, and no other level can do it.